**Code review: onboarding instructions for the Playwright MCP server in Claude Code**

The draft under review tells new hires how to give Claude a browser through the Playwright MCP (Model Context Protocol) server:

```bash
claude mcp add playwright -- npx @playwright/mcp@latest
```

It also has a to-do item for a separate Windows version of the command.

**Comment 1: add `-y`.** This option tells `npx` to install the package without prompting. The standard form is:

```bash
claude mcp add playwright -- npx -y @playwright/mcp@latest
```

**Comment 2: the missing `--transport` flag is correct.** Another reviewer asked about it. Playwright is a local server, meaning a program that Claude Code starts on the machine, and local servers use `stdio`, the default transport. Keep the `--` separator as well, since everything after it is the command Claude Code runs to start the server.

**Comment 3: say which browser opens.** Playwright drives whichever Chrome is already installed. People who want another browser append `--browser` and its name after the package:

```bash
claude mcp add playwright -- npx -y @playwright/mcp@latest --browser firefox
```

**Comment 4: drop the Windows to-do.** `claude mcp add` works the same in every shell, including PowerShell and Command Prompt, so one command serves the whole team.

**Comment 5: state where each command is typed.** The add command belongs in the terminal. Someone already inside a `claude` session uses `/mcp`, which checks and manages servers that have been added.